Zero data retention (ZDR) for end customers comes with a preliminary question when an organization uses Claude through a cloud platform. End customers are those who use Claude through the organization's product or platform. If the organization plans to offer them ZDR while setting up user profiles, the feature that distinguishes each end customer's traffic, it should first ask its account team whether it can make that offer.